Building a quarterly dashboard, an operations director at an online retailer wonders which numbers show whether agents guiding shoppers through checkout on a shared screen makes a difference.

The Form Completion Assistant use case in the partner-built Zoom plugin, in Anthropic's knowledge-work-plugins repository, names four key metrics for co-browsing form assistance with the Zoom Cobrowse SDK: form abandonment rate, time to complete, error rate per form, and customer satisfaction, measured as CSAT and NPS. It compares the first three with and without assistance. Abandonment is listed as 35% before and 8% with assistance, average time as 15 minutes against 8, and errors as 3.2 against 0.8 per form. For satisfaction it lists CSAT 4.7/5 and NPS +68. These figures are illustrative, and the use case gives no source for them, so the director tracks the four metrics using his own data.